**What is Claude actually running on when I kick off a Claude Code cloud session? Is it an empty box I have to provision myself?**

It isn't empty. When a cloud session starts, Claude Code creates an isolated virtual machine for your work and clones your GitHub repository into it. That machine arrives pre-configured with common development tools and language ecosystems, so the basics are already in place before Claude touches your code. You are not the one creating the virtual machine or copying the code over. Steps particular to your project, such as installing its dependencies, are handled by setup commands defined in your repository's configuration.